**I've used document connectors before and assume PaperOffice's Claude plugin is only for looking things up. Is that the case?**

That assumption is mistaken, because the plugin also lets Claude take action on documents. Through the PaperOffice plugin, Claude can start workflows, send documents to human review, request e-signatures and place legal holds. One of PaperOffice's own sample prompts shows the first of these: "Start our approval workflow for the new invoices." PaperOffice labels each tool as read-only, writing, or deleting and sending, so changes can require your confirmation. With e-signatures, Claude only sends the request, and a person does the signing.